**Claude Code needs no pasted snippets**

Claude Code assembles its requests and prompts itself. For that reason, Anthropic's sample prompts for Claude Opus 5.6, such as the system prompt text that asks for progress updates or the text that keeps research focused, don't have to be added to Claude Code. Their audience is applications that call the Claude API directly, where the developer writes the system prompt and sets the request parameters.